**Ask the architect: "Why do my Claude geo settings look different on every cloud?"**

*We run Claude on several clouds. Some show no workspace geo option, and the US-only surcharge seems inconsistent. Is there a pattern?*

There is, once you separate two settings. Workspace geo covers where data is stored at rest and where endpoint processing happens. Inference geo covers where the model runs.

Start with workspace geo. On Claude Models on Google Cloud (Anthropic managed) you can't configure it; each workspace simply has `"us"`. Claude Platform on AWS doesn't let you configure it either, and Claude Managed Agents sessions on that platform operate with an effective value of `"us"`. No choice is being withheld from you, since `"us"` is currently the only workspace geo.

Pricing for US-only inference falls into three groups.

The first group accepts `inference_geo: "us"` and bills it at 1.1x the standard rate on Claude 4.6 and later models. It consists of the first-party Claude API, Claude Platform on AWS and Claude Models on Google Cloud (Anthropic managed).

Claude in Microsoft Foundry reaches the same price by another route. The parameter is not applicable there. Deployments hosted on Azure can use the US Data Zone Standard deployment type, which keeps inference within the United States and carries the 1.1x multiplier.

The last group is partner-operated: Amazon Bedrock and Claude Models on Google Cloud (Google managed). The endpoint URL or inference profile decides the region, and each platform has regional pricing of its own.

Watch the two Google Cloud names closely. The Anthropic managed offering follows `inference_geo` pricing, and the Google managed offering does not.